An agent without a required realm role is not refused a token by Keycloak. In a realm that accepts grants from a self-hosted Claude Managed Agents deployment, such an agent receives a token anyway. A missing role therefore keeps the agent out only at the MCP server, where two checks can reject the token: the audience check and the scope check.